# Code review: Entra broker sign-in for a gateway in Claude Desktop on 3P

The draft below configures Claude Desktop on third-party (3P) to sign users in with Microsoft Entra ID before it calls a self-hosted LLM gateway that validates tokens as an OAuth resource server.

```json
{
  "inferenceCredentialKind": "interactive",
  "inferenceGatewayOidcAuthFlow": "broker",
  "inferenceGatewayOidc": {
    "clientId": "<desktop-app-client-id>",
    "issuer": "https://login.microsoftonline.com/{tenant-id}/v2.0",
    "bearerTokenType": "access_token",
    "resource": "https://llm.example.com",
    "browserFallback": true
  }
}
```

**Issuer: approved.** The `broker` flow needs Entra ID and this issuer form. It runs through Web Account Manager on Windows or Company Portal on macOS and can satisfy Conditional Access device and token-protection policies. It does not work on Linux.

**`resource`: remove.** This attribute sets an access-token audience, and it is meant only for `access_token` mode with a provider that supports RFC 8707. It should stay unset for Entra ID, and `browserFallback` also calls for it to be unset. Changing it makes users sign in again.

**`scopes`: add.** `access_token` is correct here, since the default `id_token` has `clientId` as its audience and an access token's audience must be the gateway. Entra ID derives the audience from the scopes, so add the API scope:

```json
"scopes": "api://<server-app-id>/.default"
```

**`browserFallback`: approved with follow-up.** Sign-in continues in the system browser if the OS broker is missing or reports a fault, so register the redirect URIs of both flows. After a fallback the app stores any refresh token that the provider returns, and a Conditional Access policy that checks the device can refuse the browser sign-in.

**Deprecation: note only.** `inferenceGatewayOidcAuthFlow` gives way to `inferenceIdpAuthFlow` with `inferenceIdpOidc`, and `inferenceGatewayOidc` to `inferenceIdpOidc` with `inferenceCredentialKind: "external-idp"`. The old keys keep working with no end date, so migrate once all desktops read the new ones.